`primary_owner` marks the primary owner of a Claude Enterprise organization, and exactly one member has it. It is one of five values the Admin API can return for a member's single organization role. `owner` denotes an organization owner, `membership_admin` someone who can manage the organization's members, and `user` a standard member. `managed` denotes a member whose permissions are granted by the custom roles attached to their groups.